Priya, a backend engineer, keeps a Slack channel for herself and Claude Tag (Claude in Slack) where she notes what she has promised to do. One note reads only "review Dan's PR". That sentence gives Claude nothing to look at when deciding whether the review has happened.

The better note carries the link to the pull request. When the promised work lives somewhere Claude can reach through the connections of that channel, a link lets Claude check the item itself. Her own channel runs with the connections an admin set for it, so she can ask `@Claude what can you access from this channel?` and have an admin add GitHub if it is missing. Her weekly follow-up prompt should also tell Claude to use the links, with the line `Check anything linked before calling it done.`